Select `read:analytics` and nothing else while creating a key for a Claude Enterprise organization, and the result may be referred to as an Analytics API key. Select exclusively scopes of the Compliance API, and the result goes by Compliance Access Key. Each label applies to a key holding only those scopes, and underneath either label the credential remains an Enterprise Admin API key.